`ToolAnnotations`, the object that describes a tool to clients in the Model Context Protocol (MCP) specification version 2026-07-28, contains hints only. Nothing guarantees that its properties give a faithful description of how the tool behaves. The caveat covers the four booleans (`readOnlyHint`, `destructiveHint`, `idempotentHint` and `openWorldHint`), and it extends to descriptive properties like `title`, the tool's human-readable title.